**What changes about memory when you host the sandbox yourself**

Files appear in a self-hosted sandbox, and the agent's edits travel back to the memory store, only because a process on your side moves them. Anthropic's infrastructure does this work for cloud sessions of Claude Managed Agents but not for self-hosted ones. Attaching a store looks identical in both cases. The party that differs is the one doing the copying, and in this beta feature on self-hosted environments that party is your worker.